Every Monday, a developer at an online bookstore compares a partner's tool list against last week's, so that she can block anything new before her storefront-bug agent gets it. The agent uses three tools out of a long list.

Claude Managed Agents (beta) has a pattern for both problems. In the MCP connector, all tools of a Model Context Protocol (MCP) server are enabled by default. Setting `default_config.enabled` to `false` on the `mcp_toolset` reverses that, and tools are then enabled by name:

```json
{
  "type": "mcp_toolset",
  "mcp_server_name": "github",
  "default_config": { "enabled": false },
  "configs": [
    { "name": "get_issue", "enabled": true },
    { "name": "list_issues", "enabled": true },
    { "name": "add_issue_comment", "enabled": true }
  ]
}
```

It suits a server with many tools when the agent needs few. It also keeps tools that the operator adds later switched off until she has reviewed them and listed them.